**Switched off ten minutes ago, still connected**

Elena is an Owner on her design agency's Claude Team plan. She turned off Remote Control in Claude Code admin settings at https://claude.ai/admin-settings/claude-code, but a developer tells her ten minutes later that his session is still connected. She starts drafting a message asking everyone to disconnect manually.

A short delay is expected. When an Owner on a Team or Enterprise plan turns Remote Control off, sessions that are already connected disconnect too, provided they run Claude Code v2.1.286 or later. They don't all drop at once. Each session disconnects the next time it refreshes the organization's policy, which happens about once an hour.

Elena can confirm that the developer's session runs v2.1.286 or later and then wait for its next policy refresh.